**Q: Managed Agents in Python: which SDK versions added multiagents, webhooks and deployments? Were they all one release?**

They were split across two releases of the Anthropic Python SDK. Version 0.100.0, released on 2026-05-06, added support for Claude Managed Agents multiagents and outcomes, webhooks and vault validation. Deployments were not in that batch. They came with version 0.109.0 on 2026-06-09, which added support for Managed Agents deployments and for environment variable credentials. So a Python project on 0.100.0 has multiagents, outcomes, webhooks and vault validation, and it needs the 0.109.0 additions for deployments or environment variable credentials.